**Q: Our CI image ships Terraform 1.9 and our `.gitignore` excludes `.terraform.lock.hcl`. Anything to fix before we add Anthropic's provider?**

**A:** Both of those need to change. The Anthropic Terraform provider (`anthropics/anthropic`, currently in beta) should be used with Terraform 1.11 or later. Write-only secrets are the reason for that minimum: they need 1.11, and your 1.9 image is below it. Upgrade the image before you add the provider. Then remove the `.gitignore` rule for `.terraform.lock.hcl` and commit that lock file to the repository along with your configuration.